**Q: Zoom RTMS: what does it stand for, and which languages have a library?**

RTMS stands for Real-Time Media Streams. The partner-built Zoom plugin in Anthropic's knowledge-work-plugins repository has a list of official Zoom repositories, and two of its RTMS entries are libraries. The first appears in the list as `zoom-rtms`, although its link goes to github.com/zoom/rtms. It is described as a cross-platform RTMS wrapper for Node.js, Python and Go. The second is `rtms-sdk-cpp`, the C++ RTMS SDK, also identified there as librtmsdk. Between them, those two repositories cover Node.js, Python, Go and C++.